The "Distribution" best practices in the plugin-structure skill's manifest reference (plugin-dev plugin, anthropics/claude-plugins-official) include three checks for a Claude Code plugin about to be shared. First, all metadata fields in the `plugin.json` manifest should be filled in before publishing. Second, the plugin should be tested on a clean install, to verify that it works without the development environment. Third, the manifest should be validated using validation tools.